# Timeline of a Zoom User OAuth or Device Flow Session

The oauth skill of the partner-built Zoom plugin, published in Anthropic's knowledge-work-plugins repository, lays out one shared timeline for Zoom's User OAuth flow and Device Flow. Both flows issue two credentials. The access token authenticates API requests, and the refresh token obtains new access tokens without the user authorizing again.

**Start: the user authorizes.** The integration now holds a valid access token and a valid refresh token.

**After 1 hour: the access token expires.** The strategy for these flows is to use the refresh token to get a new access token. The refresh request returns two things, a new access token and a new refresh token.

**At that same refresh: rotation takes effect.** According to the skill, Zoom rotates refresh tokens, so the one sent in the request becomes invalid once its replacement is issued. The skill says always to save the new refresh token and not to reuse the old one after a refresh.

**After each further hour: the cycle repeats.** Each new access token also lasts 1 hour, and each refresh again produces a new pair of tokens.

**Commonly after about 90 days: the refresh token expires.** Refreshing can no longer continue at this point. The user must re-authorize, which means restarting the OAuth flow.

The 90-day mark is approximate. The skill describes it as common for some user-based flows, notes that the lifetime varies by flow, account and app configuration, and says to treat it as changeable behavior.